`OTEL_LOG_ASSISTANT_RESPONSES` set to `0` lets Claude Desktop on 3P (third-party deployments) send prompts without Claude's responses, since `userPrompts` in `otlpContentCapture` otherwise sends both to the collector. Set it in the `env` block of the highest-priority Claude Code managed settings, not a per-user Windows registry policy, and leave `rawApiBodies` out of `otlpContentCapture`. Update all devices first, because an older version still sends responses. Also set `parentSettingsBehavior` to `"merge"` in those settings; without it, Claude Code can drop Claude Desktop's restrictions.